**Cross-session messaging in Claude Code: how it developed in August 2026**

Claude Code gained a way for one session to talk to another in version 2.1.224, released August 7, 2026. That release added cross-session `SendMessage`, which let Claude Code sessions message each other on any of your machines, and `ListAgents`, which discovered the sessions available to contact. The feature shipped for macOS and Linux.

Delivery depended on the receiving session. The same release introduced two settings, `crossSessionInbound` and `dialogExpiry`. When a message was addressed to a session running with bypassed permissions, Claude Code held it until you approved it. Messages to other sessions were delivered automatically.

Version 2.1.225 (August 8, 2026) widened who could speak first. Until then, `SendMessage` could only reply to your Remote Control sessions on other machines after they had messaged you. From 2.1.225 it could open the conversation by name, and `ListAgents` displayed those sessions in the form `name [ref]`. The release also added a safeguard for duplicate names: once you had confirmed a Remote Control recipient, Claude Code never substituted a same-named session on the local machine when the recipient's own list couldn't be checked.

Presentation changed in 2.1.228 (August 11, 2026). A cross-session message began showing its sender and body inline, where earlier versions had shown a collapsed line. For messages sent to Remote Control sessions on other machines, the sender field carried your Remote Control session name.

To see whether an installation includes these changes, check its version:

```bash
claude --version
```